The deploy for a bowling alley's lane-booking assistant is set to obtain its own credentials, and the engineer has copied two values from the Claude Console so far: an ID starting with `tnl_` and a domain like `abcd1234.tunnel.anthropic.com`. She asks a teammate whether that is everything.

Two more values are needed. She is deploying an MCP tunnel, the Claude Platform research preview feature that routes traffic to MCP servers in a private network, with programmatic access. Beyond the tunnel ID and domain, that mode calls for:

- The federation rule ID (`fdrl_...`) of the rule selected during creation, listed on the **Rules** tab of the Workload identity page.
- The organization ID, a UUID shown on the Organization page at `platform.claude.com/settings/organization`.